Changes made through the Claude Admin API's connector endpoints leave a record. An admin on an Enterprise plan might deny a connector request or remove a block, and each such change is logged. The endpoints, announced by Anthropic on December 9, 2026, are in beta and exclude HIPAA organizations. The place where all of these changes are recorded is the compliance activity feed.